**Default routing or an explicit list for schema requests on older models?**

*We use structured outputs on Claude 5.5 and earlier with server-side fallback (beta, Claude API). What changes between `fallbacks: "default"` and naming models ourselves?*

With a schema and a requested model of Claude 5.5 or earlier, `fallbacks: "default"` skips models later than Claude 5.5, so the refusal can stand. A later model is tried only if you list it in `fallbacks`.

Listing one brings two caveats. The attempt follows the later model's rules, so in rare cases it stops with `schema_enforcement_failed`. And if the request has a strict server tool other than code execution, the API returns a 400 error. Check your strict server tools before adding a later model to the list.